**When the editor tool's name changed**

*Was Claude's text editor tool renamed in the July 2025 release? I thought the new name shipped together with `max_characters`.*

No, the rename came about three months earlier. It was part of `text_editor_20250429`, released on April 29, 2025 for Claude 4, where the name was updated to reflect the tool's `str_replace`-based architecture. `str_replace` is the command that swaps an exact match of old text for new text. The July 28, 2025 release, `text_editor_20250728`, only fixed some issues and added the optional `max_characters` parameter.

In a Messages API request, the version goes in `type` and the name goes in `name`, as in this Python entry for the `tools` list:

```python
{
    "type": "text_editor_20250728",
    "name": "str_replace_based_edit_tool",
}
```